Guardrails that monitor changes, and AI such as code review that eases the load on reviewers, should be in place before a team reduces approvals. With those safeguards first, reviewers concentrate on the riskiest changes while lower-risk ones get lighter review as data supports it. Fewer human approvals for more changes should be the declared goal, and reading that goal as accepting more risk is a misconception. This is the position of Louis Claxton, Reshmi Krishna and Bernard Park in Anthropic's December 17, 2026 article "The path to an AI-native SDLC".